**Two `model` fields in an advisor tool request (Python)**

`model` appears twice in a Messages API request that uses Claude's advisor tool (beta). At the top level it selects the executor, the model that performs the task. Inside the tool definition it selects the advisor, the model consulted for strategy. This Python SDK call makes `claude-sonnet-5` the executor and `claude-opus-5-6` the advisor:

```python
import anthropic

client = anthropic.Anthropic()

response = client.beta.messages.create(
    model="claude-sonnet-5",
    max_tokens=16000,
    betas=["advisor-tool-2026-03-01"],
    tools=[
        {
            "type": "advisor_20260301",
            "name": "advisor",
            "model": "claude-opus-5-6",
        }
    ],
    messages=[{"role": "user", "content": "Write a rate limiter in Go."}],
)
```